Standard input is the wrong channel for `auth` settings when you create a `wag` credential from the terminal. On some releases of the `ant` CLI, `scope` gets lost that way and no error appears. For workload authorization grants (Claude Managed Agents, by-request Claude API beta), keep the settings on the command line with `--auth`:

```bash
ant beta:vaults:credentials create --vault-id vlt_011CZkZDLs7fYzm1hXNPeRjv \
  --display-name Tickets \
  --auth '{type: wag, mcp_server_url: "https://mcp.example.com/mcp", scope: "tickets:read"}'
```